Bringing a plugin back in line with its marketplace's default installation setting cannot be done by writing the default's value to it. In the Claude Enterprise Plugins API, any write to the `organization` target cuts the link, so future changes to the default are ignored for that plugin. The way back is `DELETE /v1/organizations/plugins/{plugin_id}/installation_settings/organization`, which does not touch group settings. The field that reports whether the link exists, `false` after such a write, is `organization_installation_preference_inherited`.